**Knowing whether a prompt edit helped**

Any edit to a Claude prompt might make performance better or worse, and without measurement the developer can only guess which happened. Seeing the effect right after each change removes that doubt and makes confident iteration possible. That immediate feedback comes from a prompt evaluation pipeline, which scores the prompt and supplies objective data on its performance.